**Listen, then speak: watching an agent work live from Ruby**

To follow a Claude Managed Agents (beta) session as it runs, a Ruby program needs its live connection in place before it gives the agent a task. Anything the session emits ahead of that connection will not show up on it, which is why sending the `user.message` first risks gaps. The working order is open, send, iterate. The opening step uses `stream_events`, the SSE method, and the last step loops with `each`:

```ruby
stream = client.beta.sessions.events.stream_events(session.id)  # 1. open
# 2. send the user.message with client.beta.sessions.events.send_
stream.each { |event| puts "#{event.type}: #{event.id}" }       # 3. iterate
```